At a marketing agency, a tools engineer is building a small admin page. Colleagues should be able to add an entry for their Claude setup, see everything added so far, open one entry and remove one that nobody uses. The entries are skills, and she needs to know which request sits behind each button.

The Claude API beta offers four skill endpoints that match those buttons:

```
POST   /v1/skills             Create Skill
GET    /v1/skills             List Skills
GET    /v1/skills/{skill_id}  Get Skill
DELETE /v1/skills/{skill_id}  Delete Skill
```

Two paths are enough because the HTTP method decides the action. On `/v1/skills`, POST creates a skill and GET lists skills. On `/v1/skills/{skill_id}`, where `skill_id` identifies one skill, GET reads it and DELETE removes it. Her "add" button sends the POST, and her "remove" button sends the DELETE.